**Seven checks for a plugin's MCP integration**

Seven conditions validate a Model Context Protocol (MCP) integration in a Claude Code plugin. Three concern setup: valid JSON in the configuration, a correct and reachable server URL, and documentation of the required environment variables. Four concern behavior: the tools show up when `/mcp` is run, OAuth or token authentication works, commands can call the tools successfully, and errors are dealt with gracefully. Together they form the validation checklist of the mcp-integration skill in plugin-dev.